**The Claude apps gateway's database role and schema migrations**

The database role that the Claude apps gateway uses to connect to PostgreSQL needs rights to create and alter tables. The gateway applies its own schema migrations at boot and on every upgrade, and those boot-time migrations create all of its data tables plus a `_migrations` table. Pointing the gateway at a database or schema dedicated to it keeps that grant narrow.